**Finding the answer when a thinking block comes first**

Code that treats the first content block as Claude's answer can pick up a `thinking` block instead when a Messages API request uses thinking. The fix is to read by block type and take the answer from `text` blocks, as this Python SDK call to Claude Opus 5.6 does:

```python
import anthropic

client = anthropic.Anthropic()

response = client.messages.create(
    model="claude-opus-5-6",
    max_tokens=16000,
    thinking={"type": "adaptive"},
    messages=[{"role": "user", "content": "What is 8% tax on $75?"}],
)

for block in response.content:
    if block.type == "text":
        print(block.text)
```